Gate agents at a regional airline type rebooking questions into a tablet while a line of passengers watches. Since the app's Messages API calls moved to Claude Sonnet 5.6, answers arrive later, and the team's first impulse is to swap models.

Swapping comes last. Claude Sonnet 5.6 can't have its thinking (the reasoning done before answering) turned off, and thinking takes time, so there are three remedies to try in order:

1. Set effort, the request parameter that controls how much the model thinks, to its `low` level: `output_config={"effort": "low"}`.
2. If responses are still too slow, prompt the model to think less. Quality can drop, especially on tasks that need reasoning, so test the harder rebooking questions.
3. Only if neither is fast enough, run Claude Sonnet 5.5 with thinking off, using `thinking={"type": "between_tools"}`.